**Q: I assumed every time a skill lands on someone's laptop, including automatic syncing, the Compliance API logs a download. Right?**

No. The `claude_skill_downloaded` activity, returned by `GET /v1/compliance/activities`, appears only when a member explicitly downloads a skill's files to their device. Three actions count: using the Download action in Claude, saving a single file from the skill viewer, and asking one of their Claude apps to install the skill.

Background syncs to the Claude apps are not recorded. Neither is viewing a skill in the app, nor a service reading a skill on the member's behalf. A member can therefore receive a skill through a background sync and have no `claude_skill_downloaded` activity for it.